**Our developers SSH into Windows machines from Claude Desktop. Will those sessions work if we set `refuse`?**

Generally not. Claude Code, which runs on the SSH host, reports no sandbox on Windows. With `sshHostSandboxUnavailable` set to `refuse`, Claude Desktop Code sessions over SSH therefore don't start on Windows hosts.

The exceptions are the cases where sessions still run under `refuse` on any host. One is a configuration that asks for no sandbox, meaning `allowedEgressHosts` contains `*` and `allowedWorkspaceFolders` is unset. Another is a host whose own Claude Code managed settings replace your policy, where `refuse` applies only if settings on the host turn a sandbox on. To run sessions inside your organization's sandbox, use a macOS or Linux host.